# Decision Guide: Which AI Fluency Competency Does Your Question Belong To?

Claude Academy's course "AI Fluency: Framework Foundations" names four competencies for working with an AI such as Claude. In order they are Delegation, Description, Discernment and, finally, Diligence. Use the question you are facing to find the one that applies.

**"Who should do this task?"** That is Delegation. A project plan records which tasks would gain from human expertise, which from AI capabilities and which from the two working together. Review those decisions before carrying out the project with Claude, and refine the plan if you have learned something that changes it.

**"How do I tell Claude what I need?"** That is Description. It comes in three parts, called Product, Process and Performance.

**"Is what I received any good?"** That is Discernment, which is divided into the same three parts: Product, Process and Performance.

**"Is this collaboration responsible, transparent and accountable?"** That is Diligence. Whereas Delegation, Description and Discernment aim primarily at effective and efficient work, Diligence deals with the ethics and safety of working with AI.

**"Who decides what goes into the final version?"** You do. Description and Discernment work together in the Description-Discernment loop, a cycle whose last step is called Integrate. At that step you contribute your own perspective, creativity or domain knowledge, make the final calls on what to keep, change or discard, and accept responsibility for the finished output.

As an illustration, a teacher building a unit plan uses Delegation when choosing to write the learning goals herself, Description when requesting activity ideas from Claude, and Discernment when reading those ideas.